An infrastructure engineer at a publishing group was drawing a map of where each vendor's data lives, and she reached the line for Anthropic's new enterprise offering without knowing which side of the map it belonged on. For Enterprise Frontier Safeguards (EFS), Anthropic's September 1, 2026 announcement gave the answer: once ready, EFS will store data in cloud infrastructure that the customer controls. If her company were eligible and obtained access, the storage location would therefore be cloud infrastructure under the company's own control. She marked the entry as planned, since Anthropic stated this about EFS when it is ready and said the rollout would start later that fall.